**Permitting an agent to list GitHub issues**

A prompt such as "List the 3 most recent issues in anthropics/claude-code" can be answered through a GitHub Model Context Protocol (MCP) server, which supplies GitHub tools to the agent. In the Claude Agent SDK, the issue-listing tool is permitted by adding it to the allowed tools option, spelled `allowed_tools` for Python and `allowedTools` for TypeScript. With the server registered as `github`, as in this Python example, the entry to add is `mcp__github__list_issues`.

```python
options = ClaudeAgentOptions(
    mcp_servers={
        "github": {
            "type": "http",
            "url": "https://api.githubcopilot.com/mcp/",
            "headers": {"Authorization": f"Bearer {os.environ['GITHUB_TOKEN']}"},
        }
    },
    allowed_tools=["mcp__github__list_issues"],
)
```